# How to route OAuth through an MCP tunnel

Use this procedure when an MCP server behind an MCP tunnel on Claude Platform (research preview) uses OAuth and its authorization server has a source-IP allowlist. Such an allowlist breaks the flow when it stops Anthropic's back end from reaching `/token`, `/register` and the discovery endpoints. You can send those backend-to-backend calls through the tunnel and leave the browser-facing `/authorize` endpoint on the public hostname that you already have. Below, `<tunnel-domain>` stands for the domain assigned to your tunnel.

**Step 1. Give the authorization server a route** in the config of the proxy, the tunnel component that forwards requests to your servers:

```yaml
routes:
  mcp: http://your-mcp-server:8080
  auth: http://your-auth-server:8080
```

Apply the edit by restarting the proxy with `docker compose restart mcp-proxy`, or with `helm upgrade`.

**Step 2. Split the endpoints in discovery metadata.** The authorization server should return this from `/.well-known/oauth-authorization-server`:

```json
{
  "issuer": "https://auth.<tunnel-domain>",
  "authorization_endpoint": "https://<your-allowlisted-host>/authorize",
  "token_endpoint": "https://auth.<tunnel-domain>/token",
  "registration_endpoint": "https://auth.<tunnel-domain>/register",
  "code_challenge_methods_supported": ["S256"]
}
```

Only `authorization_endpoint` names the allowlisted host. The issuer, token endpoint and registration endpoint all sit on the tunnel.

**Step 3. Point the MCP server at that issuer.** Its `/.well-known/oauth-protected-resource` response should list the tunnel hostname as the authorization server:

```json
{
  "resource": "https://mcp.<tunnel-domain>",
  "authorization_servers": ["https://auth.<tunnel-domain>"]
}
```

Once all three steps are done, the user's browser calls `/authorize` on the existing hostname, which the allowlist already covers. Anthropic's back end fetches the discovery documents and calls `/token` and `/register` by way of the tunnel.